**A server tool's header requirement lasts for the rest of the conversation**

Suppose turn five of a Claude Messages API conversation appends a system message that defines a server tool in full, and that tool has a beta header of its own. Turns six, seven and all that follow must send that header too. Being defined in a message changes nothing about what the tool requires. The rule covers dated tool types supplied through `tool_definition` in a `tool_addition` block, which is itself a beta capability behind `inline-tools-2026-09-15`.